For an all-day volunteer training, a nonprofit's operations manager uses an in-house tool that calls the Zoom REST API. It reports two rejected values, the session length and a coordinator's address, each with the message "Invalid field".

The partner-built Zoom plugin for Claude, in Anthropic's knowledge-work-plugins repository, explains both in its REST API common-errors reference. When `duration` is the rejected field, the duration is too long. The maximum varies by Zoom plan, so the limit to check is the one for the plan in use. When `email` is the rejected field, the email format is invalid, and the fix is to check that format.

The manager looks up the maximum for the nonprofit's plan, brings the session length within it, and corrects the mistyped address before resubmitting.